The back office of a climbing gym has an "Archive" menu item next to "Delete", but both currently fire the same delete request. It appears in two places: on a whole branch's set of membership-agent logins, and on an individual login within that set.

Claude Managed Agents (beta) has real archive operations for each level, distinct from deletion. A branch's set is a vault and a single login is a credential stored in it:

```http
POST /v1/vaults/{vault_id}/archive
POST /v1/vaults/{vault_id}/credentials/{credential_id}/archive
```

The first line is ArchiveVault and archives the vault. The second is ArchiveCredential and archives just one credential. Both use `POST` with an `/archive` suffix, while DeleteVault and DeleteCredential use `DELETE` on the path without it. The gym's developer rewires each menu item accordingly and keeps the header `anthropic-beta: managed-agents-2026-04-01`.